**Sanity check on sequencing: our cluster was breached and it held a Tunnels API key. I'd rotate the Beta tokens right after killing the keys. Correct?**

One step goes in between. For a Claude Enterprise research preview MCP tunnel that says "Use connect tokens for this tunnel" or shows a **Beta token**, a key exposed together with a cluster, host or Owner's account is handled in this order:

1. An Owner revokes each active key (**Tunnels** page, **Manage keys** under **Tunnels API**).
2. Respond to a compromised MCP tunnel.
3. Follow the exposed-key case: an Owner rotates each tunnel's Beta token, which disconnects its tunnel clients, and contacts your Anthropic account team. Tunnels marked "This is a beta tunnel" follow the beta tunnel steps, which archive them permanently. Then check each tunnel.